**Getting an agent to run without anyone starting it**

Every weekday morning, Hana, an operations lead at an online shop, has a developer start the same agent by hand. He picks the place where it runs, supplies its credentials and pastes the same opening instruction. She wants all of that bundled once so the agent can work on its own.

Claude Managed Agents, a beta on the Claude API, has a concept for this: the deployment. A deployment is a configured instance of an agent. It binds the agent to everything needed to run it autonomously: an environment, credentials, initial events and an optional schedule. Hana's opening instruction fits as an initial event, and her weekday mornings fit as the schedule. Because the schedule is optional, a deployment can also exist without one. An existing deployment can be read with `GET /v1/deployments/{deployment_id}`, sending `anthropic-beta: managed-agents-2026-04-01`.